`CLAUDE-SECURITY-RESULTS.md` is the human-readable report of the Claude Security plugin for Claude Code. Every scan writes it into a timestamped `CLAUDE-SECURITY-<timestamp>/` directory in the repository. For each finding it gives the impact, an exploit scenario, preconditions, a severity, a confidence and an outcome-focused recommendation. Severity is one of CRITICAL, HIGH, MEDIUM or LOW, assigned from exploitability and impact along the lines of the CVSS v4.0 qualitative scale.